**Q: Did Anthropic build the Givebutter integration for Claude? I'd also like to know how sign-in works and whether we can back out later.**

A: Givebutter, not Anthropic, builds and maintains it. The app appears in the Claude marketplace, where it connects a Givebutter fundraising account to Claude, and its listing credits Givebutter for both development and upkeep. Sign-in goes through OAuth, an authorization method, and Givebutter describes that authentication as handled securely. Backing out is possible whenever you choose: according to the listing, you stay in control of access and can disconnect the app at any time.